**Q: I uploaded our intermediate CA to a Claude Enterprise MCP tunnel. It was accepted, it's the only CA there, and every request fails. What's going on?**

The intermediate is the problem. A Claude Enterprise MCP tunnel requires its certificate authority (CA) to be a private, self-signed root, and an intermediate CA doesn't meet that type requirement. What makes this confusing is that the upload goes through without an error. The failure appears afterward: each request fails when the tunnel has no other CA, which matches your situation.

Add a private, self-signed root that is dedicated to the tunnel. If you issue the server certificate yourself, have it signed directly by a CA that is active on the tunnel.